**Q: Is plugin access on Claude Enterprise all-or-nothing through the API, or can it differ for a single group? Our finance plugin needs its own rule.**

It can differ. For a plugin that the organization owns, the Plugins API controls who can use it through installation settings, and a setting applies either to the whole organization or to one group:

```http
POST   /v1/organizations/plugins/{plugin_id}/installation_settings/{target}
DELETE /v1/organizations/plugins/{plugin_id}/installation_settings/{target}
```

`POST` sets the setting and `DELETE` removes it, for either kind of target. A separate call, `POST /v1/organizations/plugin_marketplaces/{marketplace_id}`, sets the default installation setting for the plugins in a marketplace. These requests take an Enterprise Admin API key and accept the `write:plugins` scope.